Three complaints about the test rig for a ski-resort information bot landed in one ticket titled "benchmark is off." One engineer doubts the code that feeds questions to the Claude API and collects replies. Another thinks correct replies are being marked wrong. A third does not believe the reported spend and response times.

The eval health checklist gives each complaint its own group of checks. Harness design asks whether the scaffolding is right, which covers the first engineer's worry. Grader design asks whether the scoring is right, which covers the second. Metrics hygiene asks whether cost and latency are measured correctly, which covers the third.

The team can split the ticket along those lines and inspect the real code, config and data for each. Two further groups cover task design and whether the eval has enough signal.